**ToolUniverse with Claude: what do I get, and what do I need to run it?**

ToolUniverse gives Claude access to a library of 600+ vetted scientific tools. Within Claude for Life Sciences it is meant for exploring large hypothesis spaces, comparing competing hypotheses, and iterating through fast-to-slow cycles of analysis. If you have several candidate explanations for a result and want to weigh them against one another, this is the integration that fits. It is available as a Desktop Extension, which means that you access it through the Claude Desktop App.